# Design note: an agent that keeps its reasoning across tool calls

**Goal.** We want an agent on the Claude API that calls tools several times for one request and carries what it worked out into later turns of the conversation.

**Why thinking fits.** Thinking is the work that Claude does before it answers, and it helps most when an answer depends on steps, which includes agent work. With thinking, an agent can reason in the gaps between its tool calls, and it can hold on to that reasoning from one turn to the next.

**Reference build.** The Claude Platform example "Build an agent that thinks across tool calls" does what we need at small scale. It constructs a little inventory agent that reasons between tool calls and keeps its reasoning as the turns go by. We will follow it before we add our own tools.

**What we store.** Responses contain thinking blocks, and our conversation history has to handle them as follows.

| Situation | Send thinking blocks back? |
|---|---|
| During a tool loop | Required |
| In other turns | Recommended, because the models that keep earlier blocks use that reasoning |

Since continuity between turns is part of the goal, we store the blocks and return them in both situations.

**If we switch models or platforms.** The blocks go along unchanged. The API drops a block that the receiving model can't read and doesn't bill it. Only some switches keep the reasoning, so each planned switch needs checking.

**Prompting.** We start without a "think step by step" instruction. If answers turn out shallow, we raise effort first, the setting for how many tokens Claude spends on the whole response.